**Q: My monitor reads `delivery_health.last_success_at` from the Claude telemetry destinations API. Where will that value live once I stop sending the beta header?**

It moves one level down, under `traces`. On requests without `anthropic-beta: telemetry-destinations-2026-08-11`, the three delivery health fields of an OpenTelemetry destination have new paths:

- `delivery_health.last_success_at` becomes `delivery_health.traces.last_success_at`
- `delivery_health.last_error_at` becomes `delivery_health.traces.last_error_at`
- `delivery_health.last_error` becomes `delivery_health.traces.last_error`

Change the monitor's paths in the same release that removes the header. Requests that still send the header keep working and keep the old paths. An SDK or CLI upgrade also switches you over, because in upgraded versions even the methods under `beta` send no header and return only the new names.